A freelancer forks the Chat SDK × Claude Managed Agents quickstart from anthropics/claude-quickstarts and adds a route that takes a chat identifier from the browser. What check should run before the route uses it?

The answer is `ownedSession()` in `src/managed-agents.ts`, the gate for every session-touching route. A conversation ID here is a Managed Agents session ID, and the server's credentials can see every session in the workspace. The ID must therefore pass four tests:

- It looks like an ID.
- It resolves.
- It belongs to this quickstart's agent.
- It is not archived.

When an ID fails, `/api/history`, the route that replays a past conversation, returns 404, and `runTurn`, which runs a research turn, refuses it. The quickstart advises forks to keep that function in the path of anything that takes a conversation ID from a client.